Three provisioning scripts invite teammates and set up workspaces at a podcast network, each with its own admin credential. When an unexpected invite goes out, nobody can tell which script sent it, and the workaround is grepping three separate log files.

The Compliance API Activity Feed, which records administrative activity across an organization, answers this in one place. When an organization admin uses an Admin API key to manage users, invites, workspaces, or API keys, the activity's `actor.type` is `admin_api_key_actor`. That actor holds `admin_api_key_id`, `ip_address`, and `user_agent`, so grouping by `admin_api_key_id` separates the scripts.

One boundary matters: the same Admin API key calling the Compliance API is logged as `api_actor`, which uses `api_key_id` instead.